**Q: We tuned effort carefully on Claude Sonnet 5. I assume the same level means the same thing on Claude Sonnet 5.5, so we just swap the model name?**

That assumption doesn't hold. Effort, the `output_config.effort` setting that controls token spending, is calibrated differently on Claude Sonnet 5.5. A given level doesn't produce the amount of thinking that it did on Claude Sonnet 5.

Run a fresh effort sweep instead of carrying the old value over: execute your evals at different levels on the new model and pick from those results. Claude Sonnet 5.5 accepts all five levels, `low`, `medium`, `high`, `xhigh` and `max`. On the Claude API its default is `high`, which is what a Messages API request gets when it sets no effort value.